**`acceptEdits` mode in Claude Code**

`acceptEdits` is one of Claude Code's permission modes, the settings that decide which actions Claude can take in a session without asking first. In a session running on your computer, it lets Claude create new files and edit existing ones in your working directory with no permission prompt. While the mode is active, the status bar reads `⏵⏵ accept edits on`. Some writes can still prompt, such as writes to protected paths. Cloud sessions follow their own description of Accept edits, so this behavior applies to local sessions.